Earlier in the day, Callum set Claude Code in VS Code to keep checking a deployment in a loop, and he also scheduled a prompt for later. The deployment has finished, and now he can't remember exactly what is still waiting to run or how to cancel just one of the two.

The agent map, opened with `/tasks`, is where to look. Claude Code 2.1.361 (January 6, 2027) added waiting loops and scheduled prompts to the agent map in VS Code, with a button to stop each one.

```
/tasks
```

Callum opens the map, finds the loop that was watching the deployment, and clicks its stop button. Because every waiting loop and scheduled prompt has its own button, he can leave the scheduled prompt alone. This addition was specific to VS Code.